**I'm drafting an on-call runbook for our self-hosted Claude Managed Agents workers. Which operational topics should it cover?**

Build it around three areas of monitoring and troubleshooting for self-hosted sandboxes, which are in beta:

1. **Reading queue depth.** A `self_hosted` environment acts as a work queue, with each session enqueued as a work item until a worker claims it.
2. **Stopping cleanly.** This applies to sessions as well as to workers, the processes on your infrastructure that run tool calls.
3. **Fixing common failures.**

One symptom is worth its own entry. A session with no connected worker stays queued and does not fail. If `workers_polling` stays at 0 when you verify that a worker is connected, treat that as a troubleshooting case.